**Support reply: "Can we set one reply mode for our whole Enterprise Grid?"**

Thanks for describing the goal: every Slack channel across your workspaces running Claude in the `thread` reply mode, where Claude opens a threaded session under new top-level messages from workspace members. The Claude Tag API, which is in beta for Claude Enterprise organizations, has no single write that does this, for three reasons.

The first is where the setting lives. Only a channel stores a reply mode. If you read a workspace, `reply_mode` is `null` every time, and sending the workspace something like `{"type": "thread"}` or `{"type": "mention_only"}` is answered with `400`. You would need one request per channel.

The second is that `thread` has exclusions that a Grid runs into often. A channel shared across workspaces never offers it, nor does one shared with another organization. Code channels, which are channels started from a parent channel, don't offer it either, and neither do channels where Claude hasn't been used. Your organization might also lack the mode entirely.

The third is that certain channels can't hold any reply mode, and a channel stored under your Grid's ID can be one of them. For these, even `{"type": "automatic"}` fails with `400`, since every value other than `null` is refused. They follow whichever mode people select in Slack, so ask a member of the channel to make the change there.

A workable plan is to list your channels, set aside the shared and code channels, write the mode to each remaining channel, and pass the refused ones to their members for review.